**What does the `anthropic_beta_tunnel_certificate` resource in the Anthropic Terraform provider actually manage?**

It manages a CA (certificate authority) certificate attached to a tunnel. You run a gateway inside your own network, and that gateway presents a server certificate. That server certificate must chain to the CA certificate registered through `anthropic_beta_tunnel_certificate`. The certificate you hand to Terraform is therefore the CA that your gateway's certificate chains up to. The Anthropic Terraform provider, installed from the source address `anthropics/anthropic`, is public beta software, so breaking changes that require configuration updates may occur.